`/v1/deployment_runs` is the top-level path for reading deployment run records in Claude Managed Agents (beta), where a run record describes one attempt to trigger a scheduled deployment. Two `GET` operations use it:

```
GET /v1/deployment_runs?deployment_id=...
GET /v1/deployment_runs/{deployment_run_id}
```

ListDeploymentRuns, the first, picks the deployment with the `deployment_id` query parameter and returns paginated results. GetDeploymentRun, the second, takes the run's own `drun_` ID as a path segment.